**A Claude Tag history that starts late or has a hole**

An organization might configure several Slack channels in Claude Tag and later find that the Activity Feed's earliest events are newer than that work, or that a whole period is blank. One thing to check is whether recording was active then, because changes leave events only during times when it is. The condition for recording is that the organization has the Compliance API turned on, so both the time before its first activation and any off period stay empty.